**Decision Guide: When to Pick Arctic Frost from the theme-factory Skill**

Arctic Frost is a theme in theme-factory, one of the skills for Claude in Anthropic's anthropics/skills repository on GitHub. Skills are folders of instructions, scripts, and resources that Claude loads for specialized tasks. The theme's definition sits at `skills/theme-factory/themes/arctic-frost.md`. Four questions help in deciding whether it suits a piece of work.

**Does the subject match?** The theme file names five kinds of content for which Arctic Frost is best used:

- healthcare presentations
- technology solutions
- winter sports
- clean tech
- pharmaceutical content

Material that falls under one of these headings is within the theme's recommended range.

**Is the tone right?** Arctic Frost takes its inspiration from winter and is described as cool and crisp. The three qualities that it is said to convey are clarity, precision, and professionalism. It fits when those are the impressions the work should leave.

**Do the colors suit the project?** Choosing Arctic Frost means working with four colors: Crisp White (`#fafafa`), Silver (`#c0c0c0`), Ice Blue (`#d4e4f7`) and Steel Blue (`#4a6fa5`). A project that calls for blues, silver and white matches this palette.

**Are the fonts acceptable?** The typography stays within the DejaVu Sans family. Headers use DejaVu Sans Bold, and body text uses DejaVu Sans. A project that is required to use some other typeface would depart from the theme's specification on this point.